**Q: How do I customize subagent rows in Claude Code? I have `subagentStatusLine` in my settings, but it seems to be ignored.**

That setting is gone. Claude Code 2.1.323 (November 12, 2026) removed `subagentStatusLine`, and subagent rows always use the default look as a result. The leftover key won't cause trouble: settings files that still hold it load as before. You can delete the entry to tidy up or leave it in place, but either way it no longer changes how subagent rows appear.